**Q: Where does the value of `ANTHROPIC_AUTH_TOKEN` come from when I'm working with a self-hosted Claude Managed Agents server?**

It's a single sign-on token, and the terminal login command prints one when you add `-print-env`. Give that command either the server's `https://` address or a port forward to `127.0.0.1`.

Then prepare a terminal that points at your server. Unset `ANTHROPIC_API_KEY` in it and put the printed token in `ANTHROPIC_AUTH_TOKEN`:

```bash
unset ANTHROPIC_API_KEY
export ANTHROPIC_AUTH_TOKEN="<printed token>"
```

For a request such as pausing an agent, the token has to belong to an administrator or to the agent's creator. It travels as `Authorization: Bearer $ANTHROPIC_AUTH_TOKEN`, replacing the `x-api-key` header.